One sentence that explains the whole period should come first in a small business growth report. Reaching that sentence means linking separate views of channels, the funnel, campaigns, products and customer sentiment, because five unconnected views amount to another dashboard. Claude receives this instruction in the third step of growth-pulse, a skill in Anthropic's Small Business plugin, and that step is titled "Find the actual story."